**The `idle` status of a Managed Agents session**

`idle` is the Claude Managed Agents (beta) session status for an agent that is waiting for input. The awaited input can be a user message or a tool confirmation. It is also the starting status of any session created without `initial_events`. That parameter is spelled `initialEvents` in the Java and PHP SDKs and `InitialEvents` in the C# and Go SDKs.